A cost accountant has just gained access to a decade-old ERP and wants Claude's other manufacturing skills to use its numbers. One custom field in that ERP matches nothing the plant tracks elsewhere.

Step 9 of the custom-connector skill in the Claude for Manufacturing plugin maps the new system onto the consolidated dataset schema, the shared shape that downstream skills read, so that they use the data without knowing it is new. Every field that the scoped need names gets mapped. Closed-job cost, for example, goes to the actual-cost columns of `production_work_orders`.

For the field with no home in the schema, the skill tells Claude to say so and stop. Either the schema's contract gains the field with a version bump, or the field stays out. Claude must never claim "no downstream skill changes" for a field that no skill can read.